A tool name such as `mcp__support__lookup_customer`, seen in a breakout of the Agent SDK workshop (`anthropics/agent-sdk-workshop`, Python), can be read by splitting it at the double underscores. After the `mcp` prefix comes `support`, the tool category, and the last part, `lookup_customer`, is the tool itself. The workshop's pre-built tools get their full names this way, so knowing a tool's category and short name is enough to write its full name from the template:

```
mcp__<category>__<tool>
```